Purchasing staff at a furniture maker ask an assistant to check supplier quotes held in a connected external system. Once in a while the lookup never happens: the turn ends early and the connected system logs no request.

Two things combine here. The assistant uses strict tool use on the Claude API with `claude-opus-5-6`, setting `strict: true` so tool inputs follow their JSON Schema, and its requests are governed by Inference hooks. In requests that Inference hooks govern, a strict call that misses its schema, or names a client tool not in the request, can make the response stop with `schema_enforcement_failed` instead of running server tools or MCP tools.

The assistant's code should check for that stop reason, discard the response, and run none of the calls in it. It also should not tell staff that the quote lookup took place, because the MCP tool may never have run.